**Can someone give me a mental model for Claude API cache invalidation? Some changes seem to cost far more than others.**

Think of the prompt cache as an ordered prefix with three levels: `tools` → `system` → `messages`. A change at one level invalidates that level plus everything after it, so the earlier the change, the more you lose.

Two cases show the difference. Modifying a tool definition hits the first level, which invalidates the entire cache: tools, system and messages. Toggling web search or citations on or off hits one level later, invalidating the system and messages caches while the tools cache isn't affected. When a cache miss surprises you, work out which level the change touches and treat all later levels as invalidated too.